**Q: Preflight checklist before running `claude -p --environment` against a repository on a git host other than GitHub?**

For Claude Code self-hosted environments (public beta on Team and Enterprise plans), check these on the runner side and in your checkout:

- **Credentials**: the runner clones `https://<host>/<owner>/<name>`, so supply git credentials that work for that address without a prompt. A host that only accepts SSH needs the `--git-ssh-rewrite` runner flag.
- **Network**: the runner must be able to reach your git host.
- **Git proxy**: if the environment's runners use the Anthropic git proxy, turn it off.
- **Branch**: push the branch you're on, because the runner clones that branch from the git host.

Your `origin` remote also needs a domain-name host, or an SSH alias for one, and an `<owner>/<name>` path.